**Following a budget pause on the event stream**

Threads report first, then usage, then the session: that is how a budget pause unfolds in Claude Managed Agents (beta). Every pausing thread produces `session.thread_status_idle` with the stop reason `budget_reached`. Cumulative usage and list cost (spend at public list rates) follow in `session.usage`. Open workflow runs that were not yet idle each receive `workflow_run.status_idle`. Directly after the usage event, with nothing in between, comes the session-wide idle notice, `session.status_idle`, whose `stop_reason` is also `budget_reached`.